# Questions and Answers: Sub Account Roles and Rooms in Zoom Classic OAuth

These answers concern Zoom's classic OAuth scopes, which are named permissions tied to lists of APIs. They follow the reference bundled with the oauth skill of the Zoom plugin for Claude (anthropics/knowledge-work-plugins).

**Which role scope is meant for sub accounts?**
That is `role:master`, for viewing and managing sub account user roles. The Role category has two other scopes: `role:read:admin` views all user roles, and `role:write:admin` views and manages all user roles.

**Does `role:master` list different APIs from `role:write:admin`?**
No. Each lists the same eight: Create a role, Update role information, Delete a role, Assign a role, Unassign a role, List roles, List members in a role and Get role information. The difference is the target, sub account user roles in one case and all user roles in the other.

**Is there a comparable scope for Zoom Rooms?**
Yes, `room:master`, described as "View and manage sub account's Zoom Rooms information".

**Which room-level operations does it include?**
It includes adding, listing and deleting rooms, reading and updating room settings and account settings, and using Zoom Room controls. Changing the Zoom Rooms app version, configuring Zoom Room Controller Apps and getting the virtual controller URL are on the list too.

**Are locations and devices covered by `room:master`?**
They are. The APIs include Add a location, Delete a location, Change a Zoom Room's location and Change the assigned parent location, plus get and update operations for location structure, profiles and settings. List Zoom Room devices is present, as are create, get, update and delete operations for device profiles.